# What turning off mail deletion does in Claude for Outlook

Claude for Outlook is an add-in that brings Claude into an Outlook inbox and calendar. Deleting mail is on by default, and an administrator can turn it off by listing `mail.delete` under `disabled_features` in the add-in's manifest.

**Blocked actions.** The add-in then refuses two kinds of action. It will not move an email, a draft, or a folder to Deleted Items, to Junk Email, or to a folder inside either one. It also will not delete emails or drafts through the Microsoft 365 connector from inside the add-in. The refusal holds in every permission mode, and users cannot approve an exception.

**Unaffected work.** Archiving, filing, flagging, and drafting remain available to Claude. A user who asks for a deletion is told that an administrator has turned this off, and can still delete the message personally in Outlook. The same reply serves as a test: after the update reaches Outlook, ask Claude to delete a test email.

**Limits.** Three paths fall outside the setting.

* The Microsoft 365 connector still deletes mail from Claude on the web, Claude Desktop, and any Claude for M365 add-in deployed without the setting. To close this path, block `outlook_trash_thread`, `outlook_batch_delete_messages`, and `outlook_delete_draft` in the Claude organization's connector settings.
* Other connectors keep their working tools for deleting mail.
* Retention policies are not covered. Claude can file a message into a folder that a retention policy empties later.